**Catching a Passed label over a failed check**

To spot a failing check that the Security posture page may present as Passed, test four things in the Compliance API's daily check: the newest `attested`, `changed`, or `renewed` activity is `completed`; it was created after your first run; `attestation` is `null`; and, on the first run comparing it, `status` is `failed` with a `current_value`. All four true is row 6: flag for review with no wait. Other `completed` activities facing `null` fall under row 7, Expected because the response never shows them, unless `status` is `not_attested` or is `failed` with a `null` `current_value`.